**I'd like a chat message posted each time a new version of one of our Managed Agents agents goes out. Is there an event that maps to that?**

`agent.updated` is the match. In Claude Managed Agents, that webhook fires only when a new agent version is published. An update that does not create a new version does not fire it, so your channel hears about version releases and nothing else. The same rule makes it unsuitable as a record of every edit.

The other agent webhooks are `agent.created`, `agent.archived` and `agent.deleted`. Add them to the subscription if the channel should also announce new and retired agents. On `agent.deleted`, the agent is permanently gone and no object is left to fetch, so build the message from the event and any data you stored earlier.